Jonas writes a market-news digest with the help of an agent that searches the web and reads pages. He would like to confirm two things: that it can open the links in its search results, and that it can follow links found in a page it has already fetched.

Both questions point to one setting in Managed Agents, the Claude API beta reached through `POST /v1/agents` with `anthropic-beta: managed-agents-2026-04-01`. The returned agent's `web_fetch` tool config contains `url_sources.server_tool_results`. It controls which of the `web_search` and `web_fetch` tools' results contribute URLs that may be fetched. When it has not been set it is null, and null allows both.

This fragment of a `web_fetch` config therefore leaves every source open:

```json
"url_sources": {
  "client_tool_results": null,
  "server_tool_results": null,
  "user_input": null
}
```